`stop_reason.event_ids` on a subagent's `session.thread_status_idle` event can name tool calls that your client hasn't seen yet. On the primary stream (the session-level event stream) of Claude Managed Agents (beta), the idle event can precede the `agent.tool_use`, `agent.mcp_tool_use`, or `agent.custom_tool_use` events that it lists. Posting `user.tool_confirmation` for one of those calls before its event arrives can return a 400 error. The fix is to answer per call: when a call's own event reaches the primary stream with `evaluated_permission` equal to `ask`, confirm it then.